An office manager named Tomas connects the Claude app to his company's MCP server for meeting rooms. He finds the event agendas in a menu, but he sees no way to fire off the room-booking function directly and suspects the connection is broken.

Nothing is wrong. Claude Code and the Claude app can each connect to an MCP server and ask for a list of everything on it, and they route the items differently. Tools, which take actions and fetch data, go to Claude. Tomas can ask Claude to use the `book_room` tool, for example by writing "Book a room for Tuesday at 2 p.m.", but he can't run it like a command. Resources (data such as an agenda) and prompts (saved messages) show up in menus, where he can attach a resource to a message or send a prompt.